The `exam-forecast` skill in the law-student plugin (Anthropic's claude-for-legal repository) grades its own sample confidence by counting the past exams it analyzed. Fewer than 3 exams earns a rating of thin, 3-5 exams is moderate, and 6 or more is strong. The rating appears near the top of the forecast in this field:

```markdown
**Sample confidence:** [thin (<3) / moderate (3-5) / strong (6+)]
```